**Comparison: starting from a hash or from an invoice or bill**

The tres-invoice-bill-matching skill in the TRES Finance plugin for Claude Code matches blockchain transactions in the TRES ledger to invoices and bills held in an ERP (enterprise resource planning system). A user can begin from either side, must bring at least one identifier, and may bring both.

| | Transaction hash | Invoice or bill identifier |
|---|---|---|
| Accepted forms | A hash such as `0x…` | Numeric internal ID, or human-facing `invoiceNumber`/`billNumber` |
| Standing | Best case, as it pins the match immediately | Accepted with or without a hash |
| Loose wording | Not applicable | Handled by the `freeText` filter on `erpInvoices` and `erpBills` |
| Date question | Not required | Always asked when no hash is given |

Loose references look like "INV-123", "Bill 9988" or "the bill for Acme last week". A user who is unsure whether an identifier denotes an invoice or a bill can still submit it, and both lookups are tried.

Without a hash, Claude is instructed to request the transaction date or an approximate date range, and to invite the user to paste the hash if it is available. The skill explains that ledger volume is high, which makes date the single most useful filter for narrowing candidates. It adds that date matters in both directions, from transaction to bill and from bill to transaction.

Both starting points share one flow of seven conversational steps: verify ERP, identify input, fetch and suggest, user picks, configure payment account and fiat, confirm and apply, and loop. In each case the skill tells Claude to be terse and to show numbered options.